Colette, a school administrator, set up Claude in Excel last week and found it useful. Now she opens Outlook expecting the same help with her mail and sees nothing. Her colleague at the district office cannot work out how to add Claude to any Office app at all.

Using Claude in Microsoft 365 starts with installing the Claude add-in, and the app a person uses most is the place to begin. Setup and plan availability for three of the apps are covered in the guide "Work across Excel, PowerPoint, and Word". Claude for Outlook has its own listing, with setup described under "Claude for Outlook", so Colette needs to follow that separately. Anyone whose add-ins are managed by an IT team should check with that team, which is the next step for her colleague if the district manages them centrally.